# Questions about beta resources in Anthropic Java SDK 3.18.0 and 3.20.0

**Does the beta user profiles resource send a beta value automatically?**
Not after version 3.18.0 (2026-12-07) of anthropic-sdk-java. That release removed the default and aligned the fields with the generally available resource, with `policy_attestations` as the one extra.

**Did the enrollment URL method survive?**
Yes, the beta resource kept it.

**Why might a profile response not match the SDK's types?**
One cause is an old beta value on the request. Both `user-profiles-2026-08-18` and `user-profiles-2026-09-04` return the older format, which the types do not describe.

**Where did `external_id` go?**
It was removed in 3.18.0, and `external_user_details.reference_id` replaced it. In the same way, `external_user_details.onboarded_at` took over from `external_user_onboarded_at`, and `programs` from `trust_grants`, whose type was also removed.

**Which beta value unlocks `policy_attestations`?**
In 3.18.0, both reads and writes needed `platform-efs-attestation-2026-11-05`. An attestation's value was an object, and setting it to null withdrew it. The eligibility list methods were different in that they attached this beta value on their own.

**What changed on beta telemetry destinations?**
Version 3.20.0 (2026-12-10) gave them `delivery_health.traces`. The rest of that release concerned projects: Admin API support for Project tags, and filtering and grouping in the usage and cost reports by Project tag and by claude.ai Project.